**Custom cron intervals for cloud scheduled tasks**

**Custom** is the option in a Claude Code cloud scheduled task's edit dialog for cadences that the preset frequencies don't cover. Create the task first, open its edit dialog, select **Custom** and enter a cron expression. This one runs every two hours:

```text
0 */2 * * *
```

From the Claude Code CLI, `/schedule update` sets a cron expression as well. There is a floor on frequency: an expression that would run more often than once per hour is rejected. Cloud scheduled tasks, previously named routines, are in research preview.